Priya's small agent app rejects any instruction package with more than 100 files, a number she picked herself. A partner's package of 300 files fails in her app, while another partner's 700-file package loads in some apps and not in others.

SEP-2640, the MCP Skills Extension proposal (created 2026-04-23, status Final), explains who needs to change. Hosts such as her app MUST support skills up to and including 512 entries in `resources`, the skill's file list, and 16 MiB (16,777,216 bytes) of total file size. They MAY support larger ones. Priya's cap of 100 is too low and must rise to at least 512. Servers SHOULD NOT serve a skill exceeding either limit, because such a skill is not guaranteed to be loadable by any conforming host. The 700-file skill is over the limit, so its author should reduce it.